**One of our older services calls the Claude API over raw HTTP and sends no trace headers. Will it be invisible in our telemetry destination?**

It can still show up. A Console telemetry destination, the OTLP endpoint your organization registers to receive the API's OpenTelemetry spans, needs no code changes and covers SDK and non-SDK clients alike, within the workspaces it's scoped to. When a request arrives without a `traceparent` header, the Claude API emits its spans anyway, but they land in a new trace because there's no parent span to attach to.

Don't confuse this with a request whose `traceparent` has the sampled bit off; the API emits nothing for that one. Find API spans by filtering on `service.name = claude-platform`. They are in beta and available on the Claude API only.